**I maintain several repos. Can Claude Code on the web work on more than one at the same time, and what do I get back?**

It can. Because Claude Code on the web (now called cloud sessions) runs in the cloud, you can run multiple tasks in parallel across different repositories, all from a single interface. Anthropic's October 20, 2025 announcement also described automatic pull request (PR) creation and clear change summaries, which Anthropic said help developers ship faster.